Device studies and drug studies follow different regulatory pathways, each with its own vocabulary: IDE for medical devices and IND for drugs. A protocol writer who works on both kinds of study can use one Claude Code skill for either, because it matches its regulatory wording to the pathway. That skill is Clinical Trial Protocol, which ships in the Claude for Healthcare plugin in the GitHub repository anthropics/healthcare and produces preliminary protocols only.